Setting up workload identity federation for an Anthropic organization from code involves service accounts, federation issuers and federation rules, and no API key gets through to those Admin API endpoints. Switching to an `sk-ant-admin...` key doesn't change the outcome. What these calls need is a bearer token scoped `org:admin`, which is why they are known as the OAuth-only endpoints. Put the token in an `authorization: Bearer` header, or export it for the SDKs and the `ant` CLI:

```bash
unset ANTHROPIC_API_KEY   # an API key would be chosen over the token
export ANTHROPIC_AUTH_TOKEN=<org:admin OAuth token>
```